**A 1 MiB minimum for session size overrides**

One mebibyte (1 MiB) is the smallest value to use when overriding a session size limit on a self-hosted Claude Managed Agents server. The floor matters because these limits can stop a session that has run very long or grown very large, with no way to continue it afterward. Two settings fall under this rule once they are changed from their defaults: `limits.max_event_read_bytes` and `limits.max_model_request_bytes`.